**Q: I expected Anthropic's servers to remember which of my async tool calls are outstanding and to flag the overdue ones. Where does that show up in the Messages API response?**

It doesn't show up anywhere. An async call is one you first answered with a `tool_result` marked `status: "running"`, and the Claude Messages API reads its state only from the conversation you send. The call counts as running until its final result is in `messages`. The API doesn't report which calls are running, and it measures no timeout.

That bookkeeping belongs to your application. It runs the work, keeps track of the running calls, does the waiting, and sends each result when it's ready. In practice, record each call's `tool_use_id` when you send the running result, because the later result has to carry the same ID.